`clear_tool_uses_20250919`, the tool result clearing strategy of the Claude API's beta context editing feature, needs nothing but its type name to be switched on. Every configuration option that is omitted takes its default value. This Python SDK call passes the beta header in `betas` and lists the strategy under `context_management`:

```python
response = client.beta.messages.create(
    model="claude-opus-5-6",
    max_tokens=4096,
    messages=[{"role": "user", "content": "Search for recent developments in AI"}],
    tools=[{"type": "web_search_20250305", "name": "web_search"}],
    betas=["context-management-2025-06-27"],
    context_management={"edits": [{"type": "clear_tool_uses_20250919"}]},
)
```